**How to write the Claude Docs for a lesson**

In Anthropic's k12-lesson-plan-creation skill (repository anthropics/k12-teacher-skills), each document in `lesson.json`, the lesson's content file, becomes either a Claude Doc or Design pages, which are printable US-Letter pages on a Design canvas. For the documents that become Docs, the skill's `claude-artifact.md` guide gives Claude these steps.

1. Begin with the lesson plan Doc. Title every Doc with the lesson and the document's name.
2. Carry over everything from that document in `lesson.json`, in the same order. A phase heading keeps its minutes, and a `number_line` goes in as a picture in the way Claude Docs' own instructions describe.
3. Set each `callout` apart from the script around it. A callout is something the teacher has to find at a glance in the middle of a lesson, so it becomes a block of its own, either a quote block or a one-cell table, with its label in bold on the first line.
4. Read the first Doc back before writing the others.
5. If a Doc can't be created, make that document Design pages instead, and don't mention Docs to the teacher.

Some lesson material has an assigned place on the Design canvas. A graphic that the teacher projects gets its own canvas page, named "Teacher figures". Tiers, translations or an extra printable go on their own page of the same canvas as another series of artboards, an artboard being the fixed surface for one printed sheet.